A public health researcher asked Claude on Claude.ai to chart his funding options without attaching a spreadsheet, so Claude filled in the numbers. One private foundation landed among the safe bets, and he is ready to clear three weeks to write for it.

He should check first. When Claude populates a grant options chart on its own, the success rates are roughly right for major federal mechanisms but less certain for foundations that don't publish them. The chart shows the shape of the decision, and the program's own page confirms any single dot. Before writing the application, he should open that foundation's program page and verify the details there. To ground the chart in his actual pipeline, he can attach a sheet with amounts, rough success rates and deadlines.